**Eleven guests trigger an exception: whose job is the error result?**

The answer depends on how the Python agent talks to the Claude API. If the application runs its own loop, it must intercept the exception from its `run_tool` dispatcher and build the flagged result for Claude:

```python
except Exception as exc:
    tool_results.append(
        {
            "type": "tool_result",
            "tool_use_id": block.id,
            "content": str(exc),
            "is_error": True,
        }
    )
```

If the tool is a `@beta_tool` function run by the beta tool runner, the SDK wraps the error and that branch is not written. In both versions of the example calendar agent, the attendee check raises `ValueError("Too many attendees (max 10)")`.